**What should our onboarding code do to set up a Claude user profile for a new account? Python shop.**

Call `client.user_profiles.create(...)` in the Anthropic Python SDK once per end customer, then persist the result. A user profile lets Anthropic separate that customer's traffic from everyone else's. For a company buying API access from you:

```python
client = anthropic.Anthropic()

profile = client.user_profiles.create(
    access_type="passthrough",
    external_user_details={"reference_id": "cust-8f2a1c", "country": "US"},
)

print(profile.id)
```

If the customer uses your product instead, it's an `application` profile, so omit `access_type`. Write the returned `id` to the customer record and have all service instances read it from there. Instances shouldn't each create their own, because every create call makes a new profile, even with a matching `reference_id`.